The `auth login` subcommand of `ant`, Anthropic's CLI, signs you in to Claude Platform through your browser.

```bash
ant auth login
```

On the first sign-in, you select an organization if you belong to more than one, and then a workspace. From then on the Anthropic SDK and the CLI use those credentials automatically. The exception is when the environment variable `ANTHROPIC_API_KEY` is set.